Developers who can already supply Claude Code with context, check what it produces, and land a commit may want to know how some teams moved from occasional use to relying on it in their daily shipping. Anthropic addresses that audience in a webinar about the patterns separating those two kinds of team. It is available on demand under the title "Claude Code Advanced Patterns: Subagents, MCP, and Scaling to Real Codebases."